**Add from GitHub: current limitation**

Add from GitHub isn't supported in the new Claude experience that merges Claude Cowork and chat into a single entry point. It is one of that experience's current limitations. The new experience is rolling out in stages on Pro, Max, and Ultra plans on web, desktop, and mobile, and it is available on Team and Enterprise plans where Chat and Cowork unified is turned on.